**My understanding is that skill-creator's head-to-head judging of two outputs gets saved as a numbered comparison file in the grading directory, with the outputs called just A and B. Correct?**

That's correct. In Anthropic's skill-creator skill, from the claude-plugins-official repository, `comparison.json` is the output of the blind comparator, and it is located at `<grading-dir>/comparison-N.json`. The two outputs under comparison are labeled A and B.

The file has five keys. `winner` names the chosen output (`"A"` in the `schemas.md` example), and `reasoning` explains the choice in prose. `rubric` holds content and structure scores for each output, `output_quality` gives each a score with strengths and weaknesses, and `expectation_results` records how many expectations each one passed.